`CoordinateTarget` (viewport `x` and `y`) and `RefTarget` (an element reference such as `"ref_2"`) are accepted by different members of Claude's browser use tool, `browser_toolset_20260801`. Six members take either shape: `left_click`, `right_click`, `middle_click`, `double_click`, `triple_click` and `hover`. Five take coordinates only: `left_click_drag` (for both `from` and `target`), `left_mouse_down`, `left_mouse_up`, `mouse_move` and `scroll`. Three take references only: `scroll_to`, `form_input` and `file_upload`.